A usage tag's value can travel with model requests from Claude Desktop on 3P (third-party deployments) inside a request header of your choosing. Only tagged requests carry it. For untagged ones, the value from `inferenceCustomHeaders` stays in place, and launcher-started Code sessions are an exception that never put the tag in the header. To turn this on, set the `header` attribute on the tag's entry in `usageTags`, which is in beta and dates from version 18.57950.0.